**`span.model_request_start` and `span.model_request_end`**

`span.model_request_start` is the session event that Claude Managed Agents on Amazon Bedrock (beta) emits when the agent initiates a model request, and `span.model_request_end` is emitted when that request completes. The end event has three fields that describe the request. `model_request_start_id` is the id of the corresponding start event, `is_error` is a boolean or null that says whether the request resulted in an error, and `model_usage` holds the token usage for that request.